**Returning a weather result in a turn that also called the advisor**

Picture a Claude API turn in which the model calls its advising model and also emits `tool_use` for a developer-defined `get_weather` tool. If the application's next request leaves the advisor tool (beta `advisor-tool-2026-03-01`) out of `tools`, it gets a 400. The same failure follows a `pause_turn` when the tool is missing from the continuing request. In both cases the consultation is unfinished, a state known as a pending advisor call, and the tool must remain declared throughout it.